Jun, a graduate student building a search tool over lab notebooks, has each passage's position in two result lists and needs one number per passage for sorting.

The multi-index RAG pipeline in the Claude Academy course on Claude with Google Cloud's Vertex AI computes that number with the Reciprocal Rank Fusion (RRF) formula:

```
RRF_score(d) = Σ(1 / (k + rank_i(d)))
```

Here `d` is a document or text chunk, `rank_i(d)` is the rank of `d` in the i-th search result, and `k` is a constant, typically 60. The sum takes one term per search result list. With vector search and BM25, a chunk ranked 1 in the first and 2 in the second scores 1/(60+1) + 1/(60+2) when `k` is 60.

A higher RRF score means a more relevant text chunk, so Jun sorts his passages in descending order of score.